# How to Produce the Quick Draft Under k12-lesson-plan-creation

Anthropic's `k12-lesson-plan-creation` skill, from the anthropics/k12-teacher-skills repository, lets a K-12 teacher see a lesson at a glance in chat before the full documents are built. These are the steps it gives Claude once a teacher has asked for that quick draft.

1. **Ground the lesson first.** Run Step 2 (grounding in standards) in full, including every Learning Commons Knowledge Graph call exactly as written, and then Step 3 (building the lesson). The draft rests on these steps and never replaces them. Sketching without Step 2 grounding counts as a critical failure.

2. **Write the draft as chat text only.** It shows:
   - one line with the grade, topic and anchor standard, given as its code plus a gist of ten words or fewer;
   - a summary of at most 3 sentences;
   - one bullet per phase, with its name, minutes and one line of what happens;
   - the actual tasks students will do, at a glance;
   - the prerequisite skills or key vocabulary the lesson assumes, so the teacher can catch a mismatch with the class;
   - the exit ticket.

3. **Match the names.** Phases, tasks, tiers and sections are called what the final plan will call them.

4. **Ask what's next in plain chat.** A typed reply can carry the changes themselves, which a picked option cannot.

5. **Revise in chat.** Apply any change requests to the draft and present it again, since changes are quick at this stage.

6. **Make the documents on approval.** Step 5 (Output) takes one turn and runs in the turn the teacher gives the go-ahead. For a teacher who chose the full packet instead of a draft, it runs immediately.